Claude Code contribution metrics were made available in beta for Claude Team and Enterprise customers at their launch on January 29, 2026. The Anthropic feature uses a GitHub integration to show pull requests merged and lines of code committed with and without Claude Code assistance, along with per-user contribution data for spotting adoption patterns.